One irreversible effect comes with enabling Enterprise Frontier Safeguards (EFS) in an existing workspace: Access Transparency, which records Anthropic personnel's access to your data in the Compliance API, stays on there permanently. In the Claude Console, the change itself means picking **Enterprise Frontier Safeguards**, the same bucket of yours in both storage settings, and your key when you have one, then saving. A question about end users gets the same answer as in EFS workspace creation. All of these selections are on the workspace's **Data retention** page.